**Can a mistake on an old Claude invoice be corrected?**

Someone who spots wrong details on an invoice after paying for Claude Pro, Max, or Ultra on the web has no means of changing them. Asking Anthropic will not produce a corrected copy either, because its internal teams can neither alter earlier invoices nor issue paid ones again. Once payment goes through, the document is a finalized invoice.